**Q: `SearchResultBlockParam` field types in Go, please. Which are strings, which aren't?**

For the Anthropic Go SDK struct `anthropic.SearchResultBlockParam`, which represents a Claude API `search_result` block of text you retrieved yourself, two fields are strings and two are structured:

- `Source`: plain string
- `Title`: plain string
- `Content`: a `[]anthropic.TextBlockParam` slice
- `Citations`: an `anthropic.CitationsConfigParam` struct

```go
anthropic.SearchResultBlockParam{
    Source:    "https://docs.example.com/install",
    Title:     "Installation",
    Content:   []anthropic.TextBlockParam{{Text: "Run the installer, then restart the terminal."}},
    Citations: anthropic.CitationsConfigParam{Enabled: anthropic.Bool(true)},
}
```

The passage text therefore goes in the `Text` of a `TextBlockParam` inside the slice, not in `Content` as a bare string. Likewise, `Citations` isn't a bool; the on switch is its `Enabled` field, set with `anthropic.Bool(true)`.